**Fewer reminders, new compaction, dropped reasoning: test these**

Sending reminders less often or relocating a file from `system` changes what Claude is told or trusts. Swapping in another compaction scheme, or deliberately dropping `thinking` blocks at a boundary, can likewise shift results. When such changes are made to stop history edits from invalidating Claude's earlier reasoning, run an eval on them, though never hold back a safety fix for it. All other changes in the effort are behavior-preserving by design. These three are the eval-gated kinds of preserved-thinking fix.